The interactive viewer in Claude Science lets you explore a file that you attached to a chat: a protein structure, molecule, sequence alignment, genome track or notebook. It opens when you select the file in the chat on a computer. There is an exception for HIPAA organizations and some Enterprise organizations, including those with the Compliance API turned on, where the file opens as plain text. Team and Enterprise plans also need **Artifacts** on for viewers.